A volunteer has just taken over social media for an animal shelter. She doesn't know which networks her predecessor hooked up or what half-formed post topics were left behind, and she would like Claude to help her take stock.

The Buffer plugin in the Claude Marketplace gives Claude tools, or named actions, suited to that. Three concern the Buffer account and its channels:

```
get_account
get_channel
list_channels
```

Three more concern ideas, which Buffer keeps on an Ideas board until the user turns them into posts:

```
create_idea
list_ideas
list_idea_groups
```

With the shelter's Buffer account connected, she can ask Claude which channels exist, which matches `list_channels`, and which ideas are saved, which matches `list_ideas` and `list_idea_groups`. A new topic of her own can be saved as well, and `create_idea` is the tool named for it.